"Why can't it just borrow my permissions, the way my own assistant does with my calendar?" a product manager asks while he and three engineers debug together in a channel with Claude.

Anthropic gives two reasons why this "act as the user" model doesn't work for Claude Tag, its product that places Claude in shared team spaces. The first is increasing agent autonomy. Agents now schedule their own tasks for later and respond to events long after the person who asked has logged off. The second is multiplayer teams. When several people are steering Claude, there is no single person whose permissions would be right all of the time.

Claude Tag uses agent identity instead, meaning that Claude holds its own admin-provisioned accounts. Admins can then define what the agent does in Slack independently of the humans involved.